"Operating Subsidiary" is the status that `get_info_from_identifiers` shows for seeds marked as acquired or as subsidiaries, according to the sector seed reference of the S&P Global funding-digest skill. Seeds are the starter companies listed for each sector. Such companies still resolve successfully in the lookup, but they return zero funding rounds. The skill therefore skips them when running funding queries.